# Code review: API keys in a Python RAG notebook for Claude

A developer adapted the setup from the Claude Cookbook guide "Retrieval augmented generation" (published July 2, 2024), which pairs Claude with embeddings from Voyage AI. This cell was submitted for review:

```python
import os
import anthropic

os.environ["ANTHROPIC_API_KEY"] = "ANTHROPIC KEY HERE"

client = anthropic.Anthropic(api_key=os.getenv("ANTHROPIC_API_KEY"))
```

**The second key is missing.** This RAG pipeline depends on two providers, so an Anthropic key alone does not complete the setup. A Voyage AI key is required too, and it belongs in the variable `VOYAGE_API_KEY`:

```python
os.environ["VOYAGE_API_KEY"] = "VOYAGE KEY HERE"
```

The name matters because `VectorDB`, the notebook's in-memory vector database class, looks it up when its caller supplies no key:

```python
import os
import voyageai

class VectorDB:
    def __init__(self, name, api_key=None):
        if api_key is None:
            api_key = os.getenv("VOYAGE_API_KEY")
        self.client = voyageai.Client(api_key=api_key)
```

That Voyage client is what generates the embeddings for the stored text chunks and for search queries.

**The placeholder is still in place.** `"ANTHROPIC KEY HERE"` is a stand-in, and so is `"VOYAGE KEY HERE"`. Each marks the spot where the real key from that provider goes.

**The client line is correct, and could be shorter.** With the Anthropic Python SDK, taking the key from the `ANTHROPIC_API_KEY` environment variable is the default behavior. The explicit argument matches the Cookbook's own code and can stay, but leaving it out is equally valid:

```python
client = anthropic.Anthropic()
```

The reviewer asked for the Voyage AI variable and real key values, and marked the shorter constructor as optional.